**The Zoom Virtual Agent API inventory in the Zoom plugin**

The Zoom plugin is a partner-built Claude plugin for planning, building and debugging Zoom integrations, kept in the GitHub repository anthropics/knowledge-work-plugins. Its rest-api skill contains a reference file, `skills/rest-api/references/virtual-agent.md`, which serves as an endpoint inventory for the Zoom Virtual Agent API. The file mirrors the official Zoom API Hub OpenAPI document for this product area. Its methods and paths were generated from the `paths` object of that document.

Two addresses anchor the inventory. The canonical OpenAPI JSON is published at https://developers.zoom.us/api-hub/virtual-agent/methods/endpoints.json, and the base URL for the API is `https://api.zoom.us/v2`.

The reference measures the API in three units. An endpoint operation is one HTTP method on one path. A path template is a path pattern, possibly with placeholders in braces, and several operations can share it. A tag is a label that groups related operations. By the reference's count, the Virtual Agent API has 12 endpoint operations spread over 9 path templates and 2 tags. The Knowledge Management tag holds 7 of the operations and the Report tag holds the remaining 5.

The file also states its own purpose. It is intended for endpoint discovery and inventory, that is, for finding which operations exist and how their paths are spelled. The rest-api skill's `examples/` folder has a different job: it shows orchestration patterns, and the reference says that it should not be treated as the canonical source of path names.